**Before I start with the Spend Limits API, is there anything to enable on the Claude Enterprise billing side? I'm honestly not sure what kind of plan we have.**

That depends on whether your Enterprise plan is usage-based or seat-based, which the help article at https://support.claude.com/en/articles/11526368 helps you determine. Usage-based plans need no usage credit setup. Seat-based plans must turn on usage credits first, in claude.ai Organization settings at https://claude.ai/admin-settings/usage. The toggle goes by either of two labels, **Turn on usage credits** or **Enable extra usage**. Should you find that you can't switch it on, ask your primary owner, an organization owner or your Anthropic account team for help.